**Allowing piped or chained commands for a session**

A command chained with `&&` or built with pipes no longer had to be approved one time only in Claude Code after version 2.1.348, released December 15, 2026. The user could grant it for the session instead. This choice appeared in the prompt that follows when auto mode, a Claude Code permission mode, blocks a command.